Olivia has inherited an iPhone app from a contractor at a property-management firm. Tenants use it to reach support through Zoom Contact Center. While preparing an update, she looks for outdated SDK usage and finds an older-looking callback in the code.

The Contact Center runbook in the Zoom plugin, from Anthropic's knowledge-work-plugins repository, flags this exact case among its version and drift checks. In the Zoom Contact Center iOS SDK, one callback is deprecated in favor of another:

```
Deprecated:   onService:error:detail:
Replacement:  onService:error:detail:description:
```

The replacement's name adds a `description:` part at the end. Olivia moves her code to `onService:error:detail:description:`. Because the runbook warns that naming and signatures can drift, she also re-checks Zoom's docs and changelog before release, as it advises.